# The command surface in Claude Agent SDK sessions

In the Claude Agent SDK, a *command* is anything you run by sending `/<name>` in a prompt. Commands share that syntax, but four different things can stand behind a name.

**Built-in commands** execute logic coded into the Claude Code process that the SDK runs. `/compact` is one of them.

**Bundled skills** are prompt artifacts that ship with Claude Code, such as `/code-review`.

**Your skills** are prompt artifacts you write yourself. Each one is a directory that holds a `SKILL.md` file. When a skill is user-invocable, its name becomes a command automatically, so sending your own `/security-check` works the same way as running a built-in. Both you and Claude can invoke any skill by default, and the skill's frontmatter can restrict either path.

**Custom command files** are flat Markdown files in `.claude/commands/`, and each filename becomes a command name. They are the older artifact form and behave the same way, and skills are their recommended successor.

Not every Claude Code command is usable from the SDK. A session can dispatch the commands that work without an interactive terminal. The `system/init` message, a system message with subtype `init`, reports the available ones in its `slash_commands` field, where all four kinds appear mixed together:

```text
Available commands: ["clear", "compact", "context", "usage", "code-review", "verify", "security-check", ...]
```

Commands that depend on an interactive terminal, for example `/theme` and `/terminal-setup`, are left out of that list. A session that configures MCP servers can also expose MCP prompts as commands.